A founder who has built a Claude Managed Agent needs a way to finish the job, or to come back later and see where things stand. That means an up-to-date overview page, a list of the primitives now owned, the log of runs with live status, one or two upgrades suited to the use case, and a hygiene check. In anthropics/launch-your-agent, a GitHub repository published as an unmaintained reference implementation, these jobs belong to the skill named `wrap-up`, version 0.2.0.